**Is a keep-alive job every few minutes really the only way to stop my Claude prompt cache going cold between visitors?**

No. Repeating a `max_tokens: 0` pre-warm request at least every 5 minutes is what the default 5-minute cache lifetime requires. When user requests arrive further apart than that, the recommended alternative is the 1-hour cache duration, requested with `"ttl": "1h"` in `cache_control`. It suits prompts that are used less often than every 5 minutes but more often than once an hour, and both durations behave the same with respect to latency. If real traffic already sends the prompt more often than every 5 minutes, stay with the 5-minute cache, which keeps refreshing at no additional charge.